**OAuth sign-in setup: the no-route case**

OAuth sign-in setup is a separate procedure for Claude Enterprise MCP tunnels, and it replaces the standard steps for adding a custom connector in one situation. Two conditions have to hold together. The MCP server's OAuth authorization server must be inside your network, or have a source-IP allowlist that blocks Anthropic. It must also have no route on the tunnel. When both are true, follow the OAuth sign-in setup and leave the standard add-connector steps aside. An authorization server that does have a route falls under different cases.